**Operator pairing in `AllowAnthropicCMEKCrypto`**

`AllowAnthropicCMEKCrypto`, in its workspace-limited form for an AWS KMS key used with Anthropic CMEK (customer-managed encryption key), pairs each encryption context key with its own condition operator.

| Condition key | Operator |
|---|---|
| `kms:EncryptionContext:anthropic:org_uuid` | `StringEquals` |
| `kms:EncryptionContext:anthropic:compartment_uuid` | `StringEqualsIfExists` |

The first row checks the Anthropic organization ID. The second holds the compartment IDs, which identify the workspaces allowed to use the key.